Architecture docs record what each system is, where it runs, its dependencies, and the real names of things like cloud projects, clusters, namespaces and hostnames. They are among the operational content that incident.io investigations draw on. Writing these documents and maintaining them is the job of `architecture-author`, one of the skills included in the incident.io plugin for Claude.